A name that works on an MCP server can still be unusable once the tool is declared as a custom tool on a Claude Managed Agents (beta) agent. Suppose an internal server offers a tool called `bash` and another called `ant__status`. The first matches a built-in agent tool, as `read` also would. The second starts with a reserved prefix, of which there are two, `ant__` and `mcp__`. Both tools need a different identifier before declaration, and the new value goes in the custom tool's `name` field.